A lecturer has a proof that survived every check but reads like a diary of detours, and she wants something fit to hand out.

The math-olympiad skill in anthropics/claude-plugins-official treats this as a separate job. Step 8, the presentation pass, runs only after correctness is established. A fresh presentation agent receives the verified proof and works from `references/presentation_prompts.md`. It asks what the simplest way to say the argument is, which lemmas should be inlined and which deserve to stand alone, and whether anything is overkill, such as constructing a double exponential when linear suffices. It also asks whether, now that the answer is known, a 3-line hindsight proof exists.

The skill's reason is that a verified-correct proof is often not a beautiful one, and the order of discovery is rarely the best order of presentation.